**An older walkthrough told me to pick "On" from a dropdown to switch the Claude Code extension's New Look design in VS Code. I only see a checkbox. Did I open the wrong setting?**

You have the right one. Before v2.1.335 of the Claude Code VS Code extension, the setting was a dropdown with **On** (`true`) and **Off** (`false`); later versions use a checkbox.

New Look controls the design of the chat panel and the sessions list, and changing it requires extension version 2.1.333 or later:

1. Search VS Code's settings for `claudeCode.newLook` and select the **User** tab.
2. Check the box to turn New Look on, or uncheck it to turn it off.
3. Run **Developer: Reload Window** from the Command Palette, and repeat that in every open window.

After the reload, both areas display the design you chose.